# What order to migrate in: from Claude Opus 5 to Claude Fable 5.2

Some migration tasks block others. This sequence suits a Messages API application that uses the advisor tool, a beta feature in which an executor model consults a second, advisor model.

**Stage 1: data retention.** This stage applies only to organizations on a legacy zero data retention (Legacy ZDR) arrangement, under which Claude Opus 5 and Claude Opus 4.8 are available. It precedes everything else: enable 30-day retention for the workspace, or confirm eligibility with the Anthropic account team. On the Claude API, Claude Fable 5.2 requests from an organization or workspace without 30-day retention return a 400 `invalid_request_error`.

**Stage 2: both model IDs, in one commit.** The executor changes from `claude-opus-5` to `claude-fable-5-2`, and the advisor's `model` changes to `claude-fable-5-2` or `claude-mythos-5-2`. Splitting the commit breaks things. Claude Opus 5 as executor accepts a range of advisors, such as Claude Opus 5 or Claude Fable 5.1, whereas Claude Fable 5.2 as executor accepts those two 5.2 models only and gives a 400 error for the rest. Claude Mythos 5.2 is limited to organizations verified through Anthropic's verification programs.

**Stage 3: measurement.** With requests succeeding, sweep the effort levels again on your own evals, because values chosen for Claude Opus 5 may not suit Claude Fable 5.2. Take new cost and latency baselines, and go through the system prompts, skills and other instructions written for earlier models.

**Stage 4: capacity, then traffic.** Look up the rate limits before redirecting production load. Claude Fable 5.2 is limited separately from Claude Opus 5, with lower token limits at each tier.